An associate at a boutique advisory firm is tired of re-explaining the firm's slide master every time she needs a deck. She wants to hand over the branded PowerPoint file once and have it available for future work. The ppt-template-creator skill, part of the financial-analysis vertical plugin in Anthropic's anthropics/financial-services GitHub repository, fits that need. It takes a PowerPoint template the user provides and turns it into a self-contained skill that can generate presentations later. It does not make presentations itself, and its description says to use it "ONLY when a user wants to create a reusable skill from their template." If she only needed one deck for tomorrow's meeting, the right tool would be the `pptx` skill.